The Notion connector, according to its Claude marketplace listing, lets users "share one brain across agents." The listing uses that phrase for storing memories and skills in Notion. Its stated aim is that a user's agents follow the user's preferences and ways of working. This is the last of the four key features that the listing gives for the connector.